A QA engineer lets Claude Code split a big refactor among several helpers. Her log of tool calls turns into one undifferentiated stream, and she can't tell which helper ran which command.

The log comes from a hook, a command that Claude Code runs at lifecycle events with JSON on stdin. Two fields tell the script which agent the hook fired in. `agent_id` is the unique identifier of the subagent or in-process teammate, and `agent_type` is the agent name, such as `"Explore"` or `"security-reviewer"`. Grouping by `agent_type` shows the kind of agent, while `agent_id` separates individual ones.

```python
import json, sys

d = json.load(sys.stdin)
with open("/tmp/agents.log", "a") as log:
    print(d.get("agent_type"), d.get("agent_id"), d["hook_event_name"], file=log)
```

The script uses `.get` because `agent_type` is present when the session uses `--agent` or the hook fires inside a subagent, so other calls may lack it.